**Q: Two configurations sit about 3 points apart in Anthropic's Chartography results on Claude Managed Agents. Is that a real difference?**

Treat it cautiously. Each score on this 100-question chart-reading benchmark pools only two runs per configuration (three for Claude Opus 5.5), and the spread between runs reached up to 10 points. A 3-point gap fits inside that spread.

Keep any comparison within this set of runs. Claude Sonnet 4.6 did the grading instead of the benchmark's reference judge, and the models ran with tools, so the scores can't be compared with the published leaderboard. They also can't be compared with the Chartography results in the Claude Opus 5.5 system card, which used a different grader and ran at `max` effort.